**Claude's approval page appeared. Test done?**

*Testing connector sign-up with Claude on my test server. I approved on Claude's page, so I assume that was the consent step and I'm finished.*

You're partway. Claude's approval page and your own permission screen are separate, and a correct run of this beta flow shows both. After you add `&idp_hint=claude`, expect:

1. Your **Continue with Claude** page, if you built one
2. Sign-in with the test Claude account
3. Claude's approval page
4. Your sign-up steps, if any
5. Your permission screen
6. A return to Claude with the connector connected, after you allow access

Also confirm that your privacy policy and terms appeared before the account was created. Finally, remove the custom connector that you added for the test.